**Why Claude Code may request one scope beyond a pinned list**

So that an access token can be refreshed without sending you through another browser sign-in, Claude Code may append one scope to the list you pinned for an MCP (Model Context Protocol) server. Suppose the server's config contains the following:

```json
"oauth": {
  "scopes": "channels:read chat:write search:read"
}
```

Those three scopes in `oauth.scopes` gain a fourth when the authorization server lists it in `scopes_supported`. The appended scope is `offline_access`.